**Our IT admin is out until next week. Am I locked out of Claude for Outlook till then? And if I skip the setup screen, can I find the admin link later?**

You are not locked out. When the setup screen is waiting on your administrator to approve access or assign you, select "Continue without mailbox access" to use Claude on the email you have open. The other features, such as triage, search, and free/busy lookups, stay off until your administrator acts.

The link remains reachable after you continue. At the message box, find the row with the + button and select the warning button there. It offers the same link or request for your administrator, plus Retry, which you select after they have acted.